**My MCP tool call died with an error long before `MCP_TOOL_TIMEOUT`. Is that a bug?**

*I thought that variable was the only time limit Claude Code puts on MCP calls.*

It isn't the only one. Claude Code also has an idle timeout, set in milliseconds with `CLAUDE_CODE_MCP_TOOL_IDLE_TIMEOUT` (v2.1.187 or later). If an MCP server sends neither a response nor a progress notification for that long, the tool call aborts with an error and doesn't wait out the overall `MCP_TOOL_TIMEOUT`.

The check covers stdio, HTTP, SSE and WebSocket servers, plus claude.ai connectors. IDE servers and SDK in-process servers aren't subject to it. Stdio servers were exempt before v2.1.203, so a silent stdio server wouldn't have triggered this error on an older version but can now.